The Claude web search tool comes in three versions, each identified by the string placed in the tool's `type` field. `web_search_20250305` performs basic web search. `web_search_20260209` introduces dynamic filtering, in which Claude writes and runs code to filter search results before they enter the context window. `web_search_20260318` adds control over response inclusion, a feature meant for agentic workflows, and it keeps dynamic filtering.